**"Fix the model, then tune effort": the blind spot**

"Fix the model, then tune effort" is a cost-search procedure that locks in one Claude model at default effort and afterwards adjusts only the effort setting. It cannot discover a configuration that is frequently the cheapest: a stronger model running at lower effort. Stronger models tend to finish the same task with fewer tokens, so they can win on cost as well as score. Measurements support the direction of that token saving but give no fixed size for it.